**Should I paste the failing transcripts into the pull request for my eval hill-climb?**

No, point to them. The short text report that closes a hill-climb on a Claude-powered app is a companion to `report.html`, not a replacement. Per-case detail lives in `report.html`, along with transcripts in the full viewer or trace files in the lite version, and the text report refers readers there rather than duplicating that material inline. Put the report in the PR description if you want a PR, or in a markdown file otherwise. Spend its space on things like the headline test-score delta, the per-round table, and the changes now applied to the codebase, each tagged `[REQUIRED]` or `[TUNE]`.